**Priority Tier commitments and Claude Opus 5.6**

A Priority Tier commitment changes how you prepare for Claude Opus 5.6: plan your capacity without Priority Tier. The step applies when Messages API workloads migrate from Claude Opus 4.8, Opus 4.7, Opus 4.6, Opus 4.5 or Opus 4.1 and you have a commitment. It isn't listed for migrations that start from Claude Opus 5, Claude Opus 5.5 or Claude Sonnet 5, 5.5 and 5.6.